**`quickdesign video extract-audio`**

`quickdesign video extract-audio` is the QuickDesign CLI command that the quickdesign plugin's UGC video pipeline uses to pull Segment 1's audio into an MP3 file for voice continuity. A raw ffmpeg command serves as the fallback. The step is mandatory whenever a video has more than one segment, and single-segment videos skip it.

```bash
quickdesign video extract-audio <seg1.mp4> -o <seg1-audio.mp3>
# OR raw ffmpeg fallback:
# ffmpeg -y -i <seg1.mp4> -vn -acodec libmp3lame -q:a 2 <seg1-audio.mp3>
```